Career goals change, and a plan built around product management, design and research may later need room for something new, such as UX writing. Starting over is unnecessary. Pass the newly found job posting to Claude in a follow-up prompt, and it will analyze the role and revise the existing action plan. The layout of the plan stays as it was, and the content is adjusted to fit the changed circumstances.